# Risk register entry: shared enforcement exposure on resold Claude API access

**Risk.** Our company sells developers access to Claude through a gateway that carries our own brand. A developer who uses that access in a way that draws enforcement from Anthropic could get our entire organization restricted or banned.

**Why the exposure exists.** Anthropic attributes a Claude API request to whichever organization sends it. The gateway sends every call, so all developer traffic is recorded under our organization. Branding gives no separation: a developer who never encounters the word "Claude" still produces requests that arrive under our organization. Anthropic calls these developers our end customers, meaning customers who use Claude through our product or platform.

**Mitigation.** Adopt user profiles, a Claude API feature in which each profile stands for one end customer. With them, Anthropic can separate a given developer's requests from those of other developers and from the calls we make for our own purposes. A restriction or ban can then be applied to that developer's profile instead of to the organization.

**Controls.**

| Control | What it requires |
|---|---|
| Creation | A user profile exists for each developer who uses the gateway. |
| Attribution | The profile's ID travels with every request the gateway makes for that developer. |
| Verification | We check that developer requests really do carry a user profile ID. |

**Residual risk.** Creating profiles does not complete the mitigation, because the ID has to be sent request by request. The register entry stays open until the attribution and verification controls are both in place.